The Workspace data retention setting in the Claude Console, available to Claude API organizations that use zero data retention, can be changed only by an Admin, Owner, or Primary Owner of the organization. Users who hold any other role and are members of the Workspace can see the setting, but they can't change it.